An internal admin script at a translation agency skips the SDK's typed methods in one spot. It calls the client's low-level request method and asks for the plain HTTP response class back. The author is now upgrading the `anthropic` Python SDK from 0.x to 1.x and finds `cast_to=httpx.Response` in that call.

The low-level methods (`client.get`, `client.post` and their siblings) are affected by the SDK's move from `httpx` to its fork `httpx2`. In 1.x, the type involved in that `cast_to` usage is `httpx2.Response`, so the argument is written `cast_to=httpx2.Response`. The class has the same attributes as the old one, which leaves the code reading the result unchanged.

If the script uses `httpx` for nothing except the SDK, changing its import to `import httpx2 as httpx` covers this, since the name `httpx.Response` then refers to the `httpx2` class.